The matter-workspace skill of the commercial-legal plugin (anthropics/claude-for-legal) manages separate folders for each client or engagement, and it lists conflicts and retention among the things it does not handle. It runs no conflicts check: conflicts are the job of the practitioner or firm, and the intake interview captures only what the user declares. It does not enforce retention either. Closing a matter archives it and does not delete it, and retention policy is out of scope.